A wedding planner's assistant works well until a client returns to a chat days later. The next message fails with a 404, and the app tells her to start over.

The assistant uses message threads (beta, header `message-threads-2026-08-12`, Claude Messages API), which keep a conversation on the server only for a short time. A 404 with `error.details.error_code` set to `thread_not_found` is recoverable from the app's own copy of the conversation:

1. Remove any `cache_control` breakpoints from earlier messages in that copy.
2. Send the full conversation, including the client's new message, with `system`, `tools` and `"thread": {"type": "create"}`. Omit any response that stopped with `schema_enforcement_failed`, a stop that can occur on models later than Claude 5.5 when output doesn't match a schema.
3. Use the new response `id` as `previous_message_id` on the next continue request.

The client keeps her history and the chat proceeds on a fresh thread.